Which tools gain the most from worked samples of their input? In the Claude API, the answer is complex ones: tools whose values must follow a particular format, tools with parameters that may be left out, and tools that take objects inside objects. For these, concrete valid inputs demonstrate to Claude how the tool is used more effectively. A clear description remains the most important part of a definition, and the samples go in the optional `input_examples` field.